A library's catalog assistant has just run a book search that Claude requested. The developer holds the matching titles in a dictionary and needs to hand them back so that they are tied to the request that produced them.

On the Claude API, the output goes in a `tool_result` content block. Claude's request arrived as a `tool_use` block with a unique `id`, and the result's `tool_use_id` must match that value. In the Python SDK, `block` below is the `tool_use` block from `response.content`, `result` is the search output and `messages` is the conversation list:

```python
import json

messages.append({"role": "assistant", "content": response.content})
messages.append({"role": "user", "content": [{
    "type": "tool_result",
    "tool_use_id": block.id,
    "content": json.dumps(result),
}]})
```

The result travels in a user message, after the assistant response that asked for it. The developer then calls `client.messages.create()` again with the updated `messages`.